A live coding assistant streams Claude's replies into an editor panel, and its developer wanted a small meter showing how many tokens went to reasoning. Her handler looked for the number in each event as it arrived and found nothing through most of the stream.

On the Claude API, the count of tokens spent on thinking, Claude's reasoning before an answer, is `thinking_tokens`, which sits inside `output_tokens_details` in the usage data. When a response is streamed, `output_tokens_details` arrives only in the final `message_delta` event. Earlier events don't carry it.

The fix is to leave the meter blank while text streams, then read `output_tokens_details.thinking_tokens` from the last `message_delta` and fill it in. That value is a portion of `output_tokens`, the billed total, so she can show it as a share of that number.